Before writing a database table to mirror his agent's saved notes, Yusuf, a backend developer at a fitness startup, needs to know which columns to create.

The example response for List Memories, a beta Claude API endpoint on Amazon Bedrock, shows what a `memory` item contains:

```json
{
  "id": "mem_011CZkZ9X2dpNyB6YbtxvB6e",
  "content_sha256": "ba7936d94c84d948a2232088f78228f175df6a8353b2d5bc9228eee5794a0024",
  "content_size_bytes": 28,
  "created_at": "2026-03-15T10:00:00Z",
  "memory_store_id": "memstore_01Wf3kQ8tZxB2mVr7HcJ4aNd",
  "memory_version_id": "memver_011CZkZBJq5dWxk9fVLNcPht",
  "path": "/preferences/formatting.md",
  "type": "memory",
  "updated_at": "2026-03-15T10:00:00Z",
  "content": null
}
```

Three fields are identifiers with distinct prefixes: `mem_` for the memory, `memstore_` for its store and `memver_` for its version. The item also carries a path, a content hash, a size in bytes and two timestamps. Yusuf makes the `content` column nullable, because the default `basic` view returns `null` there and only `view=full` includes the text.